**Reading a cURL hostname to identify the endpoint type**

Someone inheriting a cURL script for Claude Models on Google Cloud (Google managed) can tell from the host which endpoint type it uses. A host with a region prefix, following `{region}-aiplatform.googleapis.com`, is a regional endpoint. A host containing `us.rep` or `eu.rep`, namely `aiplatform.us.rep.googleapis.com` or `aiplatform.eu.rep.googleapis.com`, is a multi-region endpoint. The bare `aiplatform.googleapis.com` is the global endpoint. The host is only one of two parts that depend on the type; the URL's `locations` segment is the other.